Two people at a coworking space disagree about the member help chatbot being built on the Claude API. The developer wants to test whether answers are good, while the operations head cares about staff time and member happiness. Both belong in the success criteria, which should be defined with the support team as measurable benchmarks and backed by detailed evaluations.

The first group shows how well Claude performs the defined tasks:

- query comprehension accuracy
- response relevance
- response accuracy
- citation provision relevance
- topic adherence
- content generation effectiveness
- escalation efficiency

The second group shows the business impact of using Claude for support:

- sentiment maintenance
- deflection rate, the share of inquiries handled without a human
- customer satisfaction score
- average handle time

The developer's tests map to the first list, and the operations head's reports map to the second.